Scans by the Claude Security plugin for Claude Code are nondeterministic, meaning that repeating a scan does not guarantee the same result. Two scans of identical code can surface different findings. According to the plugin's README, the same scan also finds more over time as models improve, and running scans regularly builds coverage of the codebase.